A solutions architect at a retail chain has been asked to plan the company's first generative AI application. His draft lists a model provider on one line and then a long row of question marks for everything else the app will need around the model. He wonders whether a model endpoint is all he can expect from a provider.

Amazon Bedrock gives him more than model access. Alongside foundation models from leading AI companies like Anthropic, this fully managed service provides a broad set of capabilities needed to build generative AI applications with security, privacy, and responsible AI. Those capabilities include customizing Claude models with the company's data through fine-tuning or Retrieval Augmented Generation (RAG), and building agents that execute tasks using enterprise systems. He can plan the application around Amazon Bedrock for both the model and these capabilities.